**Q: Hi, new to this! I turned on a Skill in my Claude settings last week. Will it carry over into PowerPoint and Outlook, or is that a separate thing?**

It depends on how you sign in. If you use your Claude account directly, Skills (reusable task recipes) that you've enabled in your Claude settings are available in all the Claude for M365 add-ins: Excel, PowerPoint, Word, and Outlook. The `/` list in each app's sidebar does leave out Skills that aren't relevant to that app.

If your add-in connects through a third-party platform such as Amazon Bedrock, Google Cloud Vertex AI, Microsoft Foundry, or an LLM gateway, Skills from your Claude settings don't carry over. Built-in skills, admin-provided skills, and skills you upload are available there.